Which is tried first by an Anthropic SDK, Workload Identity Federation or the active profile? It depends on the version. Current SDKs mirror the `ant` CLI's order minus its platform steps, so federation precedes the active or default profile on disk. The reverse holds in three older lines: Python below 2.0, PHP below 1.0 and TypeScript below 1.0, the last of which puts a `default` profile before federation too.